Bulk categories are handed off before any reading begins when a tool has been configured for them: Claude checks `ai-tool-handoff` ahead of opening the documents and hands off first if both conditions hold. At the other end of the work, after findings are drafted in house memo format, consents move on to the closing checklist. Both instructions belong to the diligence-issue-extraction skill in Anthropic's corporate-legal plugin, published in the claude-for-legal GitHub repository.